**Self-test: images and names for the Claude Enterprise MCP tunnel stack**

Answer each item before reading the explanation below it.

**1. You plan to serve the tunnel stack's images from your own registry. Do you verify the release before or after it reaches that registry?**

Before. Verification is done at the public addresses, and copying follows. Copy by digest, and pick a tool that preserves the digest; `crane copy` is one example.

**2. On Helm, which keys go under `gateway.image` and `tunnel.client.image` for unmodified copies?**

Just `repository`. Leaving the rest unset means that the digests in the chart apply to your copies. The pull Secret for the registry is listed separately, under `imagePullSecrets`.

**3. What changes in those Helm values if you built the images yourself for a forward proxy?**

You add `digest` beside `repository` for those images.

**4. Those forward proxy images need refreshing. Do you redo the whole forward proxy setup?**

No. Go through only the five steps that add the forward proxy's CA to the images. Pinning the digests is part of what you repeat.

**5. A Linux host already runs an install called `mcp-tunnel` under Docker Compose. Where does the name of a second install, `mcp-tunnel-3`, go?**

It goes on the deployment directory, the one that contains `docker-compose.yaml`. Compose derives a project's name from its directory.

**6. What if the second install is deployed by Argo CD?**

Both the Application and its namespace get the new name.

**7. Should the commands for the original install switch to the new name too?**

They should not. The substitution for `mcp-tunnel` applies to the new install alone, and it covers every step and command for that install, during setup and afterward.